Before his committee meeting, a doctoral candidate in plant genetics wants to show on one whiteboard where his project could go if the current approach stalls. He is unsure what belongs on it.

Phase 1 of the Decision Tree Navigation skill, part of Anthropic's bio-research plugin, is called "Map Your Decision Tree" and asks the researcher to identify four things:

1. **Initial plan:** What was the intended path?
2. **Branch points:** Where might alternative paths emerge?
3. **Decision criteria:** What determines which branch to take?
4. **New information:** What could change the landscape?

The map matters because a project's landscape changes once work begins: experiments teach lessons, papers appear, technology advances and assumptions get tested. The candidate would draw his intended path, mark its forks, note what decides each fork, and list the developments that could alter the picture.